**Q: Subagent should compact sooner than my main chat. Possible?**

It is, starting with Claude Code 2.1.296, released October 9, 2026. That version added `autoCompactWindow`, which lets a subagent auto-compact earlier than the main conversation's window would have it compact.

The field can go in either of two places: the frontmatter of the subagent's file, or a definition passed through `--agents`. Because it sits in the subagent's own definition, you choose it for that subagent. If you aren't sure that your installation includes the field, check the version first:

```bash
claude --version
```